A Connected Sheet is a Google Sheets tab backed by live BigQuery data. Claude for Google Workspace, the beta extension that adds a Claude sidebar to Docs, Sheets, and Slides, can't read such a tab. To work with the data, use Data, Data connectors, Extract to copy the rows into a regular tab, and then ask Claude again.